**`thinking_tokens` frames and `user_message_uuid`**

`thinking_tokens` frames report thinking progress during a Claude Code turn. In the TypeScript Agent SDK, v0.3.260 or later, each of these frames carries `user_message_uuid`, the `uuid` of the message the turn is answering. An application can therefore credit the progress to the right message without waiting for the turn's first reply. As with other echoes, the field appears only if the turn answers a message you sent with its optional `uuid` set.